Two records can exist for one blocked request under Inference hooks: the one your AI security server keeps and the one Anthropic adds to the Activity Feed. Linking them takes a shared value, and the `reference_id` your server returned with the deny verdict plays that role. Every denial for a Claude Enterprise organization is logged in the feed as a compliance activity carrying it. To pull those entries and join them to your data, look for the activity named `inference_hooks_request_denied`.